The 400 error reading "bound to a different conversation" is how Claude Sonnet 5.6 responds by default when a Messages API request sends back a thinking block whose preceding context has changed. The API compares three things that come before the block: the system prompt, the tools, and the messages. All of them must be unchanged. Claude Sonnet 5.5 might accept the very same request, so code that edits earlier turns should be found and reviewed before the switch.